The on-call engineer at a hosting company that relays Claude API access to its tenants sees `linked_billing_required` in the logs and wants a short list of things to check.

The company is limited to billing customers, a restriction that Anthropic sets on some organizations that pass access on. Every model request must then use Linked billing, a beta feature of Claude Platform OAuth, to bill a linked user profile, the record that stands for a customer. The Claude API returns this error in three cases:

1. The model request doesn't bill a user profile.
2. It bills a profile whose `access_type` is `application`. Only `passthrough` profiles can be billed.
3. It bills a profile linked to the organization that owns the app while the app's status is anything other than **Testing**.

She checks `bill_to` first, then the profile's access type, then which organization the profile is linked to.